**Someone handed me a plugin file for Claude Desktop. I'm new to administering Claude for Government, so how do I get it to our members?**

A plugin bundles skills and commands for Claude Desktop, and you add it from the Claude for Government web portal. The steps are short:

1. On the Plugins card, select Add plugins.
2. Drop in the plugin's file.
3. Check the preview.
4. Choose how members get the plugin.
5. Add it.

No device-side work follows. Claude Desktop picks up the plugin the next time it checks for changes, so you have nothing to send out to members' machines.